**Q: I just cloned anthropics/healthcare. What lives where at the top level?**

The repository for Claude for Healthcare has four main entries:

```
healthcare/
├── .claude-plugin/marketplace.json
├── plugins/healthcare/
├── servers/
└── managed-agents/
```

Besides the `.claude-plugin/marketplace.json` file, `plugins/healthcare/` holds the plugin itself. The `servers/` folder is for source code of customer-hosted MCP (Model Context Protocol) servers, runnable with npx/uvx. In `managed-agents/` are agent.yaml templates for the Managed Agents API.

The README also states a plan in the future tense: servers for customer-private data, such as FHIR and claims feeds, will live in `servers/` as runnable packages.